Claude's Compliance API is, according to Anthropic, what security and compliance teams rely on to see how Claude is used across their organization. It serves audits and eDiscovery and spares teams from deploying separate logging infrastructure for each surface. When Anthropic extended coverage to Claude Cowork and Claude Code on August 11, 2026, it said the change closed a gap, since those sessions now show up alongside Claude chats.